**Prompt caching on Claude Sonnet 5.6: the 512-token floor**

Prompt caching applies only to prompts that reach a model-specific length, called the minimum cacheable prompt. Claude Sonnet 5.6 sets that length at 512 tokens. That is half of the 1,024 tokens required by Claude Sonnet 5, Claude Sonnet 4.6, Claude Sonnet 4.5 and Claude Sonnet 4, and one eighth of the 4,096 tokens required by Claude Haiku 4.5. After a migration from any of those models, shorter prompts become eligible for caching.